**Calling `server/discover` is optional for MCP clients**

`server/discover`, the Model Context Protocol (MCP) RPC that returns a server's supported protocol versions, capabilities and identity, does not have to be called by a client. In MCP version `2026-07-28` it is described as a mandatory RPC, yet calling it is optional. A client is free to send any request directly and to handle a version error if one comes back.